**`client.organization.retrieve` (Anthropic TypeScript SDK)**

`client.organization.retrieve()` is called with empty parentheses in the Anthropic TypeScript SDK: it accepts neither an ID nor a parameters object. It sends GET /v1/organizations/me and returns `OrganizationInfo`. The SDK namespace is the singular `organization`, while the URL path uses the plural `organizations` followed by the fixed segment `me`.

```ts
client.organization.retrieve() // -> OrganizationInfo
```